**`status` on `anthropic_beta_external_storage`**

`status` is a read-only attribute of the `anthropic_beta_external_storage` resource in the Anthropic Terraform provider. It contains four nested blocks, all read-only: `active`, `available`, `draining` and `pending_configuration`. The first three each carry the attributes `healthy` and `last_checked_at`, and `draining` also carries `removal_started`. The schema lists no attributes under `pending_configuration`.